A mobile developer, Saoirse, notices something odd in a test. Her lint server's tool, which Claude Code calls automatically before file writes, reported an error, and yet the write went through. She had expected an error from the checker to halt it.

This is how MCP tool hooks work in Claude Code. When the tool called by an `mcp_tool` hook returns `isError: true`, the hook produces a non-blocking error, meaning execution continues. To have the action blocked instead, Saoirse sets `onFailure: "block"` on the hook:

```json
{
  "type": "mcp_tool",
  "server": "my_server",
  "tool": "security_scan",
  "onFailure": "block"
}
```

The field's other value is `"continue"`. With `"block"` in place, an `isError: true` result from the tool stops the action that triggered the hook.